Mei, a QA tester, needs her browser-testing loop to move its reuse markers forward each turn without leftover ones piling up past the limit.

Anthropic's article "Best practices for computer and browser use with Claude" (May 13, 2026) offers an example function for prompt cache breakpoints, of which the Claude API allows four. It first strips every existing `cache_control` marker, then walks messages and blocks in reverse, marking the newest `tool_result` blocks until it reaches `max_breakpoints`, which defaults to 3.

```python
def set_trailing_cache_control(messages, max_breakpoints=3):
    """Place up to `max_breakpoints` ephemeral cache_control markers on the
    most recent tool_result blocks, after clearing any existing markers."""
    for msg in messages:
        for block in msg.get("content", []):
            if isinstance(block, dict):
                block.pop("cache_control", None)

    placed = 0
    for msg in reversed(messages):
        for block in reversed(msg.get("content", [])):
            if placed >= max_breakpoints:
                return
            if isinstance(block, dict) and block.get("type") == "tool_result":
                block["cache_control"] = {"type": "ephemeral"}
                placed += 1
```